# Glossary: the vocabulary of cache diagnostics

Cache diagnostics compares a request with an earlier one to explain prompt cache misses. It is stable on the Claude API and on Claude Models on Google Cloud (Anthropic managed).

**Fingerprint.** Hashes and token-count estimates that the API stores for a limited time, keyed by response `id`, only for requests that include a `diagnostics` object.

**`diagnostics` (response field).** The comparison result. Code has to handle three forms: `null`, `{"cache_miss_reason": null}` while the comparison is pending, and an object whose `cache_miss_reason` is filled in.

**`cache_miss_reason`.** A discriminated union on `type`, with six possible types.

**`*_changed` types.** The four types that point at a part of the request: `model_changed` (`model`), `system_changed` (`system`), `tools_changed` (`tools`) and `messages_changed` (`messages`). Each also carries `cache_missed_input_tokens`.

**`cache_missed_input_tokens`.** An integer estimate of the input tokens positioned after the divergence point, which shows roughly how much cacheable prefix was lost. The API derives it from byte lengths before tokenization, so it indicates magnitude and is unsuitable for billing. It can differ from `usage.input_tokens` and occasionally exceed it.

**`previous_message_not_found`.** No fingerprint exists for the supplied `previous_message_id`, so no comparison was produced and nothing is implied about whether the request changed. Typical causes are an earlier request sent without `diagnostics`, an earlier request from a different workspace, or too much elapsed time. Sending `diagnostics` on every turn and spacing turns closely avoids it.

**`unavailable`.** The second type with no comparison behind it. The request itself was processed normally, but diagnostic information was not available, as with a very long conversation that diverges beyond the comparison horizon. Repeated occurrences call for the manual prompt caching troubleshooting checks.